# Design note: a chat display for resumed streams

A chat interface built on Resumable Messages (Claude API beta, header `resumption-2026-10-08`) has to show one continuous answer even when the turn spans several streamed responses. The design keeps two separate pieces of state: the stored blocks and the text on screen.

**Stored blocks.** Block numbering begins at `index` 0 in every response, so a table keyed by index for the whole turn would mix unrelated blocks. Each response gets a fresh table, filled from all of its deltas, replayed ones included. When `content_block_stop` carries `"incomplete": true`, that block is excluded from `content`. The raw stream never fills `incomplete_content`, the informational list for cut-off blocks. The SDK's streaming helpers do the move from `content` to `incomplete_content` themselves.

**On-screen text.** A resuming request transmits the interrupted block again from its beginning. Each `content_block_delta` has a `replayed` flag, which is `true` for output that the paused response already delivered and `false` for fresh output. The display drops a replayed delta only if that output was already shown.

```sse
event: content_block_delta
data: {"type": "content_block_delta", "index": 0, "replayed": true, "delta": {"type": "text_delta", "text": "An ind"}}
```

This delta always goes into the stored block, and it goes to the screen only when "An ind" has not appeared there yet.

**Token capture.** A paused stream finishes with `content_block_stop`, `message_delta` and `message_stop`, in that order. The reader must continue past the block stop, because the token is in `message_delta` at `delta.stop_details.resumption`, as `{"type": "available", "token": "..."}`.